Only two pages in Anthropic's Claude for Manufacturing plugin are live dashboards updated in place in the Claude artifact store: the Operations Command Center and the Quality Register. Any other command-center page a skill produces is still offered in the conversation with its placement line, unchanged by the arrival of live dashboards. The file that describes that treatment is `command-center.md`.